Adaeze runs IT for a group of companies set up as a parent organization with several linked Claude Enterprise organizations beneath it. She wanted to read a plugin release in one subsidiary without obtaining a separate key from that subsidiary.

The optional `organization_id` query parameter of the Get Plugin Version endpoint, in the Claude API's Plugins API, covers this. It works for a `read:org_audit` or `read:compliance_org_data` key created for all of a parent organization's linked organizations (the compliance scope only while the Compliance API is enabled). Such a key can name a child of that parent and read it instead of the organization the key was created in. The value is the child's UUID or its `org_`-prefixed ID:

```bash
curl "https://api.anthropic.com/v1/organizations/plugins/$PLUGIN_ID/versions/latest?organization_id=$CHILD_ORG_ID" \
    -H 'anthropic-version: 2026-10-21' \
    -H "Authorization: Bearer $ANTHROPIC_API_KEY"
```